To stop anyone regenerating a design that already exists, Anthropic's Small Business plugin has Claude mark a reused post with its origin, such as "Repurpose of Jul 8 IG", and mark each email `Text-only` ahead of presenting the calendar. A post that does need design work carries a value like "Canva (social)". These values sit in the `Path` column, which determines whether a row goes to Canva at all. It is one of seven columns (Date, Channel, Path, Theme, Asset type, Angle, Status) in the one-row-per-post calendar of the social-content-engine skill.